# Study Note: Time Saved, at Three Scales

Several nonprofits quoted on Anthropic's Claude for Nonprofits page describe their results in terms of time. Their self-reported accounts can be arranged by the size of the job.

**Single tasks and workflows.** Start Early said that Claude's first contribution was saving staff time on tasks such as formatting. It sees the nonprofit skills, the ready-made skills in the Claude for Nonprofits plugin, as offering a vision of AI that supports whole workflows instead of single tasks. StriveTogether said that those skills help it pull relationship history from its CRM (its relationship records system), find funding opportunities, and link a funder's goals to its programmatic work, leaving more time for relationships.

**An analysis: ten days to half an hour.** One nonprofit reported that Claude delivers in half an hour what an analyst once needed ten days to produce. As an example, it cited locating in its data the places where women are having to cross borders to access care, a finding that reveals unmet need.

**A curriculum: years to a week.** The makers of Rumi built it with Claude "so every teacher can have a coach in their pocket." Expert teams used to spend years turning a national curriculum into a year of daily lessons, they said, and their agents now do it in a week before coaching teachers each day in their own language. Their reported figures are 16,000 teachers, 418,000 learners, 6 countries, and a 95% share of teachers who rate the lesson plans as useful. Rumi is open source, so others can use it too.